**I ran `helm upgrade` on the `cma-server` chart about four months after installing, hoping to refresh the environment key early, and the expiry date didn't move. Bug?**

That is the expected behavior in self-hosted Claude Managed Agents. Each time the server chart's `helm upgrade` command runs, it stores a new environment key in the Secret only if the current key expires within 60 days. A key is valid for 365 days, so at four months yours was far outside that window.

Nothing else renews this key, so it expires if no server chart upgrade runs during those last 60 days. Schedule one in that period, then run `kubectl -n cma rollout restart deployment/cma-dispatcher` so that the dispatcher picks up the new key.